A parcel-locker network posts door statuses back to its agent. The developer treats every failed post alike, which loses results during brief overloads and hides a revoked key.

The TypeScript reference loop for Claude Managed Agents (beta) raises the SDK's retries and wraps sending in its own `while (true)`:

```typescript
const sessions = client.withOptions({ maxRetries: 10 }).beta.sessions;
// inside the retry loop:
await sessions.events.send(session.id, { events: [event] }, { signal });
```

A failure is classified by `const status = error.status ?? 500`. Statuses 408, 409, 429 and 5xx, along with a missing status, are retried after `await sleep(10_000, undefined, { signal })`. That `sleep` is `setTimeout` imported from `node:timers/promises`, and the `AbortSignal` can cut the wait short.

A 401 or 403 is thrown, as is any error that isn't an `Anthropic.APIError` and any error after the signal aborted. Other statuses below 500 drop the event, because a retry can't change the answer; an archived session is one example.